**My colleague and I both have something labeled "Claude Science," but the guide she sent me doesn't match what I see at all. Can't I just go by the name on the screen?**

The name won't settle it. The old Claude Science desktop app, which has closed, and the current Claude Science in Claude are both called **Claude Science** on screen. Each has its own documentation, so your colleague may have sent you a guide for the other one. Check two things: how you got it and where you open it. A separately downloaded app, or the `claude-science` command, points to the old desktop app. If it was added to Claude and you open it in a chat on web, desktop, or mobile, you have the current Claude Science and should read the Claude Science overview.